A machine learning engineer at a sign-language learning company wants to move her per-frame analysis onto a worker thread, but she needs each frame to stay alive after the function that delivered it returns. The raw video capture example for the Zoom Video SDK, in the partner-built Zoom plugin of anthropics/knowledge-work-plugins, shows the pattern. Inside the `onRawDataFrameReceived()` callback, the code checks `data->CanAddRef()`, calls `data->AddRef()` so the frame survives after the callback, and queues it. The processing thread must call `frame->Release()` when it is done with the frame.

```cpp
void onRawDataFrameReceived(YUVRawDataI420* data) override {
    if (data->CanAddRef()) {
        data->AddRef();
        m_frameQueue.push(data);
    }
}

void ProcessingLoop() {
    while (m_running) {
        YUVRawDataI420* frame = m_frameQueue.pop();
        if (frame) {
            ProcessFrame(frame);
            frame->Release();
        }
    }
}
```